Should a pipeline keep uploading or hand the problem to support when skill registration with claude.ai has failed twice? In the Claude Plugins API, the answer is in the response to the repeated upload, not the first `registration_pending` error. A temporary failure permits another try after `retry-after`, up to a cap you choose, because each try adds a version. Otherwise, stop and send support the `request_id`. The header that separates the two is `x-should-retry`, `true` for the first case and `false` for the second.